**Finding workspace-key session usage on the Console Usage page**

*New here. Our app starts Claude Managed Agents sessions with a workspace key, and I hear the usage goes under some Anthropic-run account. How do I spot it in the Claude Console?*

The Usage page (`platform.claude.com/spending/api-usage`) exposes it in two ways. First, open the **Account** filter, where the Anthropic-managed service account is listed by its ID, a value beginning with `svac_`. Second, set **Group by** to **API key**, and that account's usage is labeled **Managed Agents**. Anthropic creates one such account in each workspace where sessions run, and it covers sessions started with a workspace key or by a deployment. Managed Agents is in beta.